Four signs tell a developer that Claude's reasoning needs tuning. The chosen model may reply with no thinking until a request asks for it. A conversation may contain just a few difficult turns among easy ones. A question that deserved care may get a quick, thin reply, or a simple one may draw lengthy reasoning. Each is a reason to adjust adaptive thinking on Claude Platform, where Claude determines its thinking per request.